**Is it true that I shouldn't copy everything from Zoom's official Team Chat sample bots as is, particularly how credentials are set?**

That's right. The Team Chat samples reference in the partner-built Zoom plugin for Claude warns that some of the Zoom samples may use deprecated patterns, and hardcoded credentials are one it marks "Don't Use":

```javascript
// Hardcoded credentials
const CLIENT_ID = 'abc123';
```

The replacement, marked "Use This," reads the value from an environment variable:

```javascript
// Environment variables
const CLIENT_ID = process.env.ZOOM_CLIENT_ID;
```

The warning says that some samples *may* contain such patterns. Where one does write a credential directly into the code, the guidance is to switch it to an environment variable.